Checking a pull request for bugs and getting it ready to merge are handled by two separate Anthropic features, for customers on a Team or Enterprise plan who use GitHub. The bug check is done by Code Review, while help with merge readiness comes from Claude Ship, a feature marked as beta. Both appear on the Claude Code product page as part of turning issues into pull requests.